Two bug reports land on the same morning at a restaurant supply wholesaler. In one, the purchasing agent says a price-history lookup failed outright. In the other, it answered but overlooked some vendors. The developer suspects a single flaky connection.

They are two separate behaviors of self-hosted Claude Managed Agents, which handles large output from Model Context Protocol (MCP) servers, the servers that give agents tools in other systems, according to size:

- **Over 8 MiB:** the response is refused, and the model reads an error instead of the tool's result. That matches the failed lookup.
- **Long, but within 8 MiB:** the server stores the result, yet the model might read only part of it because long results are shortened. That fits the overlooked vendors.

Checking each response's size against 8 MiB tells the developer which case a report belongs to.